Revoking an app integration, the Claude Console registration behind App Attest authentication, permanently ends that integration's access to Claude. Use it on an app that is compromised or retired. It reaches every bundle ID in the integration, revokes the tokens that are still outstanding, and blocks devices from requesting more. An app built on the beta Claude for Foundation Models Swift package regains access only if you create a new integration and update the app to use the new client ID.